Sticky notes with resource IDs cover the monitor of an engineer working on a hiking-trail suggestion agent. She remembers what things are called and would like the shell to fetch the IDs for her.

The `ant` CLI can do that for Claude Managed Agents. Adding `--format raw --transform 'data.#(name=="<name>").id' --raw-output` to a list command returns the ID of the resource with that name. Against the self-hosted Docker Compose development stack, which names its environment `compose-sandbox`, she looks up an agent called `Quickstart agent` and that environment:

```bash
AGENT_ID=$(ant beta:agents list --format raw \
  --transform 'data.#(name=="Quickstart agent").id' --raw-output)
ENVIRONMENT_ID=$(ant beta:environments list --format raw \
  --transform 'data.#(name=="compose-sandbox").id' --raw-output)
```

These two IDs are what a new session is started from. She runs the commands in her `ant` terminal, where `ANTHROPIC_BASE_URL` is `http://127.0.0.1:8400` and `ANTHROPIC_API_KEY` is the server API key. Without those variables, `ant` calls the hosted service.